Keeping certain memories exactly as they are, applying one output convention throughout a store, or naming a topic to concentrate on are all forms of high-level guidance that a dream can follow. In Claude Managed Agents, a dream (research preview on the Claude API) reorganizes agent memory, and such guidance shapes its reading, its merge-or-drop decisions and the structure of the output store. Developers supply it through the optional `instructions` field, written `Instructions` in the C# and Go SDKs.